Position bias is one of the LLM-judge biases listed in the audit checklist of the eval-audit-and-sweep skill, in Anthropic's cwc-workshops GitHub repository. An LLM judge is a model that an eval's grader calls to score outputs. According to the checklist, judges comparing two responses side by side systematically favour one position regardless of content. Claude is told to check for one of two mitigations: A/B order randomised per example, or each pair scored twice with the positions swapped and the results averaged.